**Q: I've published on beehiiv for years and I'm careful about the site. I assume design-website in the Claude plugin restyles it without showing me the colours or fonts. Is that how it works?**

A: It isn't. The Claude plugin marketplace listing for the Beehiiv plugin says that `design-website` works from a palette and type plan, covering colours and typography, that the publisher reviews. The look is applied to the draft of the website. Its aim is to give a beehiiv website a distinctive appearance that fits three things about the newsletter: its subject, its audience and its voice. As the publisher, you are the person who reviews the palette and type plan behind that look.